**The `model` field of a Claude Code plugin agent**

`model` is a required frontmatter field that sets which model a Claude Code plugin agent uses. The plugin-dev agent-development skill lists four values with its own labels: `inherit` uses the same model as the parent, `sonnet` selects Claude Sonnet ("balanced"), `opus` selects Claude Opus ("most capable, expensive") and `haiku` selects Claude Haiku ("fast, cheap"). The skill recommends `inherit` unless the agent needs specific model capabilities.

```yaml
model: inherit
```